In her first week at a ticketing company, a junior developer is handed a large old codebase with almost nothing written down about how it works. She is expected to maintain it and doesn't know where to begin.

Anthropic's Code Modernization Playbook covers this situation under knowledge preservation. It says that Claude Code and other agentic coding tools can generate documentation by running a single command or text prompt. According to the playbook, that documentation gives new developers the context they need to understand and maintain systems effectively.

The developer's practical step is therefore small: she or a teammate can give Claude Code a text prompt asking it to document the codebase, then use the result as context for maintenance work. The playbook lists improved knowledge preservation as one of four returns of code modernization, together with speed and scale of development, risk reduction and financial gains.